# Postmortem: Three Bugs in an Output Collector

A team's TypeScript service collects the files that a Claude Managed Agents session (beta; one run of a stored agent) produces. Testing turned up three defects, each traced to an assumption about the Files API.

**Defect 1: the collector sometimes found no outputs.** It called `client.beta.files.list` the moment `session.status_idle` arrived. Output files show up in the list after a short indexing lag of about 1-3 seconds. The team now retries once or twice on an empty list.

**Defect 2: the collector treated the input file as an output.** A list scoped with `scope_id: session.id` includes the files mounted into the session as well as those the agent wrote. Entries whose `downloadable` field is false are now skipped.

**Defect 3: local paths came from `f.filename`.** That value is untrusted, so it cannot be used as a path. Paths are now built from the session ID and `f.id`, and the filename appears only in a log line.

```typescript
import fs from "fs";
import { setTimeout as sleep } from "node:timers/promises";

const listFiles = () =>
  client.beta.files.list({
    scope_id: session.id,
    betas: ["managed-agents-2026-04-01"],
  });

let files = await listFiles();
for (let i = 0; i < 2 && files.data.length === 0; i++) {
  await sleep(2000);
  files = await listFiles();
}

const outDir = `session_files/${session.id}`;
fs.mkdirSync(outDir, { recursive: true });
for (const f of files.data) {
  if (!f.downloadable) continue;
  const resp = await client.beta.files.download(f.id);
  const buffer = Buffer.from(await resp.arrayBuffer());
  fs.writeFileSync(`${outDir}/${f.id}`, buffer);
  console.log(`Saved ${f.filename} as ${f.id}`);
}
```

The download returns a response object, so its bytes are read with `arrayBuffer()` and wrapped in a `Buffer` before `fs.writeFileSync` stores them.